**Claude Managed Agents and MCP tunnels**

Claude Managed Agents can use MCP tunnels on Claude Platform to reach private Model Context Protocol (MCP) servers. This support is a research preview and spans all models. The tunnel feature has required beta headers, `mcp-client-2026-11-21`, `mcp-client-2026-09-15` or `mcp-client-2025-11-20`, but the only API named against them is the Messages API; Managed Agents is absent from that list. In the Claude Console, an agent gets a tunneled server by selecting the tunnel and supplying a **Subdomain** and **Path**.